The lockout logic of the morning-plant-pulse skill in Claude for Manufacturing, which decides the machines to lock out, has two rules for difficult dates. A closed record whose date cannot be read lists the machine when it is down, or when its output has stopped while other machines run; otherwise the machine is named in `cannot_tell`. An ambiguous date such as 12/4/2026 could mean 4 December or 12 April, and it counts as the later of the two that is no later than tomorrow.